Confirming that a downloaded eligibility list file matches its version takes two comparisons, one of length and one of SHA-256 hash, and a mismatch in just one of them calls for a fresh download. The reference values are the version's `file.size_bytes` for length and `file.sha256` for the hash. This check applies to files that Anthropic-approved platforms fetch with Download Eligibility List, the Claude API's beta User Profiles endpoint shown here:

```
GET /v1/user_profiles/eligibility_lists/{eligibility_list_id}/content
```